**To shorten saved Voyage AI vectors, should I drop dimensions at random, take every fourth one, or what?**

Keep the leading dimensions. Voyage AI models that support multiple output dimensions, such as `voyage-code-4`, generate Matryoshka embeddings. Matryoshka learning creates coarse-to-fine representations within a single vector, and the method for shortening a stored vector of this kind is to retain its leading subset of dimensions. Going from 1024 to 256 means keeping the first 256 values.

One step is required afterward: normalize the truncated vectors again, dividing each by its Euclidean norm so that it is back to length 1. For vectors you have yet to create, pass `output_dimension` (for example, `output_dimension=256`) and the API returns the shorter form.